**A server error came back even though `fallbacks` was set**

Seeing a server error, an overload or a rate limit on a Claude Messages API request that includes `fallbacks` is expected. When the first model hits one of these, the app gets it as it normally would, without a switch to another model. The switch happens only after a safety classifier declines the request, and only if the category of that refusal isn't excluded. This is how server-side fallback, the beta feature behind `fallbacks`, is defined.